# Meeting Assets and Recording Resources in Zoom for Claude: A Comparison

The Claude marketplace listing for the Zoom for Claude connector describes two kinds of material that users can reach. Meeting assets belong to a meeting, while recording-specific resources belong to a recording.

| | Meeting assets | Recording-specific resources |
|---|---|---|
| Examples named | AI summaries, docs, recordings, whiteboards | Transcripts, summaries, next steps, playback links |
| Tool with the matching name | `get_meeting_assets` | `get_recording_resource` |

Summaries show up in both columns: AI summaries count among the meeting assets, and summaries are also among the resources of a recording. A recording is itself one of the meeting assets, whereas its transcript and playback link fall under the recording-specific resources. Docs and whiteboards are named only on the meeting side, and next steps only on the recording side.

Before retrieving either kind, a user has to find the right meeting. Zoom for Claude lets users search their Zoom meetings using natural language. Besides the two tools in the table, its tools for finding meetings and their materials are `search_meetings`, `recordings_list`, `search`, `search_describe_capabilities`, and `ask`.

The two kinds of material come together in the work that follows a meeting. According to the listing, users can generate agendas, capture notes, identify action items, and follow up, relying on the transcript, the summary, and the materials that were shared.